"Which of these do I have to resend myself?" asks an engineer on a fleet-maintenance tool that turns mechanics' notes into work orders with Claude. Her catch block lumps every failure together.

The Anthropic Java SDK already retries a fixed group of failures without any code from her:

- connection errors and timeouts
- 408 Request Timeout
- 409 Conflict
- 429 Too Many Requests
- any 5xx server error

One rule overrides that list. When a response from the Claude API carries an `x-should-retry` header, whose value is `true` or `false`, the SDK obeys the header and sets the status code aside. A status on the list that arrives with `false` is therefore not repeated, and `true` asks for another attempt. By default the SDK retries up to two times, for three attempts overall.